Updating the plugins of a Claude Tag Bundle can affect work that is already under way in Slack. The Bundle gives Claude tools in the channels and workspaces it's attached to, and when its plugin list changes, a session running in a channel that uses the Bundle can end, with a new session starting in its place. The update is made through the Claude Tag API, which is in beta and which only Claude Enterprise organizations can use.